**Worked example: one conversation, two sets of books**

Consider a bookkeeper who handles QuickBooks Online for two small businesses, a bakery and a landscaping firm. She uses Intuit QuickBooks, a plugin in the Claude marketplace (claude.com/marketplace/plugins/quickbooks-labs) that lets users do their QuickBooks Online bookkeeping in Claude. Each step below relies on a capability that the plugin's marketplace listing describes.

1. **Bakery transactions.** She asks Claude to categorize and match the bakery's transactions, then to reconcile its accounts, meaning to check that the books agree with the account statements. The listing names all three tasks.

2. **A bakery invoice.** A catering customer needs to be billed, so she asks for an invoice and a payment link. According to the listing, creating and sending invoices, estimates and payment links always comes "with a preview and your confirmation first." She reviews the preview and confirms before the invoice goes out.

3. **Changing companies.** She moves on to the landscaping firm. The listing states that users can switch between companies in one conversation, so she continues in the conversation she already has open.

4. **Landscaping records.** She asks Claude to record a supplier's bill, a fuel expense and a payment. The listing's preview-and-confirmation condition covers recording bills, expenses and payments as well, so she sees a preview and confirms before they are recorded.

5. **An estimate.** Finally, she has an estimate prepared for a prospective client. As with the invoice, she checks the preview and approves it before it is sent.